**I want a clean OAuth login in the MCP Inspector CLI. `--relogin` just wipes the local cache, doesn't it?**

It does more than that. `--relogin` deletes the stored OAuth for the server URL before connecting, and it also revokes the grant at the authorization server. To drop only the local state and skip revocation, add `--no-revoke`.

```bash
# Delete stored OAuth and revoke the grant
mcp-inspector --cli --transport http --server-url https://api.example/mcp \
  --relogin --method tools/list

# Delete stored OAuth, skip revocation
mcp-inspector --cli --transport http --server-url https://api.example/mcp \
  --relogin --no-revoke --method tools/list
```

The flag works for HTTP/SSE servers only. The Inspector's clients share tokens on disk, so the entry you delete is the one the web client and TUI use as well.